A site reliability engineer is tidying up old roles in his company's AWS account. Before removing any, he wants to see which of them his organization's agents run under.

The `anthropic_beta_agents` data source in the Anthropic Terraform provider exposes this through `items.execution_identity`, the execution principal for runs of an agent. It has two read-only nested attributes. The first, `aws_role`, contains `role_arn`, a String holding the IAM role's ARN. The second, `service_account`, has no listed attributes of its own, so there is no further value to read beneath it.

The path he needs is `execution_identity.aws_role.role_arn`:

```hcl
data "anthropic_beta_agents" "all" {}

output "agent_roles" {
  value = {
    for a in data.anthropic_beta_agents.all.items :
    a.id => try(a.execution_identity.aws_role.role_arn, null)
  }
}
```